**"The server is ours, so nothing is kept"**

Two developers are building a trivia-night generator in which Claude pulls questions from the team's own remote server. One assumes that because the tools run on their machine, Anthropic keeps nothing of the exchange. The other checks.

The generator uses Claude's MCP connector, a beta feature that connects the Messages API to remote Model Context Protocol servers. It applies to `/v1/messages` requests that include `mcp_servers`. These requests are not eligible for zero data retention (ZDR), and ZDR arrangements do not cover the connector. The feature is also not HIPAA eligible.

Data exchanged with MCP servers, including tool definitions and execution results, is retained according to Anthropic's standard data retention policy. For the trivia generator, that covers both the definitions of the question-lookup tools and the questions those tools return, so the first developer's assumption is wrong.